A small recruiting firm's Go service has Claude draft outreach and send it, but a recruiter wants to okay each recipient first. The service uses `BetaToolRunner`, the Anthropic Go SDK's beta automatic tool loop, which always runs the tools Claude calls. The okay therefore goes at the start of the tool's handler:

```go
type SendEmailInput struct {
    To string `json:"to" jsonschema:"required"`
}

sendEmailTool, err := toolrunner.NewBetaToolFromJSONSchema("send_email", "Send an email",
    func(ctx context.Context, input SendEmailInput) (anthropic.BetaToolResultBlockParamContentUnion, error) {
        if !approved(input.To) {
            return anthropic.BetaToolResultBlockParamContentUnion{}, fmt.Errorf("denied by the user: %s", input.To)
        }
        if err := sendEmail(input.To); err != nil {
            return anthropic.BetaToolResultBlockParamContentUnion{}, err
        }
        return anthropic.BetaToolResultBlockParamContentUnion{
            OfText: &anthropic.BetaTextBlockParam{Text: "sent to " + input.To},
        }, nil
    },
)
```

`toolrunner.NewBetaToolFromJSONSchema` takes the name, description and handler, and builds the schema from the struct tags. The firm supplies `approved` and `sendEmail`. On refusal, `sendEmail` is never reached and Claude gets an error result. Because one turn's handlers run concurrently, `approved` must be safe in parallel.